Limits, retries and hedges all target the slowest (p99) tasks in a Claude API workload, but they are not interchangeable. Which one fits depends on why those tasks are slow. The first step is therefore diagnosis: examine the slow tasks and find the cause, such as a loop that never finishes, replies that run long or a call that stalls. Choosing the lever comes after that.